A fitness company's story-driven running app needs Claude Fable on Amazon Bedrock, and its developer is about to enable data retention, the storing of prompts and responses. She pictures a switch that touches only that model. A meal-planner team shares the AWS account and region and intends to call Claude Opus 5.6.

The switch is wider than one model. Bedrock's retention setting applies to the entire AWS account in each region where it is set. A project can also hold a setting of its own.

Once retention is on for Claude Fable, prompts and responses for Claude Opus 5.6 are retained too, unless Anthropic or AWS has confirmed the account for zero data retention with that model. Both teams should check the account's setting in each region they use, along with any project-level setting.